**After updating a Claude Tag Bundle's write list, must I call `retrieve` again to log the resulting state?**

The update's own response already has it. In the Claude Tag API (beta, Claude Enterprise organizations only), updating a Bundle's repositories returns an object of type `bundle_repositories` with the `bundle_id` and both lists, even when the request carried just one of them.

Here is the response after a request that sent only `repositories` in order to add `acme/web`:

```json
{
  "type": "bundle_repositories",
  "bundle_id": "capp_011CZkZjLP1cWxj5EtMmdgbq",
  "repositories": ["acme-labs/*", "acme/api", "acme/web"],
  "read_only_repositories": ["acme/docs"]
}
```

`repositories` is the write access list with the new entry. `read_only_repositories` still shows `acme/docs`, because an update keeps a list that you don't send. In the Python SDK, they are `result.repositories` and `result.read_only_repositories`.